Fetching the same result more than once, stating how long it is retained and cleaning it up do not depend on how Model Context Protocol (MCP) messages travel. A fix made in the transport would also be uneven: stream management and retries can be adjusted for sHTTP, while stdio offers no comparable extension points. To avoid that transport-specific fragmentation, SEP-1686 (created 2025-10-20, now a historical record) defined tasks as a data-layer primitive that behaves the same way on every transport.